A bakery owner drops hints to Claude: business is slow on weekdays, and the shop window looks bare. She hopes it will infer that she wants wording for a sign, and she is disappointed when she has to explain herself in follow-up messages.

The Claude Academy course "Claude with Amazon Bedrock" suggests a different mental picture. Claude responds best when a prompt treats it as a capable assistant who needs clear direction, not as someone left to guess what is wanted. In practice that means two moves: start with a direct action verb, such as "Write," "Create," or "Generate," and be specific about the task.

Her hints turn into one instruction: "Write three short window signs promoting a weekday coffee-and-croissant deal." The action, the item and the limits now sit in the first line.